A backend developer is asked to support a colleague's Flutter app for virtual property tours. The colleague proposes putting the Zoom keys directly in the app to save time, and the backend developer wants to know what belongs where.

The Video SDK Flutter preflight runbook in the Zoom plugin (GitHub repository anthropics/knowledge-work-plugins) lists what must be in place. The Video SDK app credentials, the SDK Key and Secret, are stored server-side. The session JWT token that the app uses to join is generated by the backend. The session fields `sessionName`, `userName` and role type are resolved before joining.

Under this arrangement the keys stay on the server, and the app fetches a token from it. The runbook's decision tree shows why these items matter: it traces a join that fails immediately to an invalid or expired token or a session field mismatch.